**Retrieving a skill with AWS credentials**

A team that authenticates with AWS credentials fetches a skill by signing the request with SigV4 for the service `aws-external-anthropic`. The session token travels in `x-amz-security-token`, and `anthropic-workspace-id` carries the workspace ID from `ANTHROPIC_AWS_WORKSPACE_ID`:

```bash
curl https://aws-external-anthropic.$AWS_REGION.api.aws/v1/skills/$SKILL_ID \
    -H 'anthropic-version: 2026-10-21' \
    --aws-sigv4 "aws:amz:$AWS_REGION:aws-external-anthropic" \
    --user "$AWS_ACCESS_KEY_ID:$AWS_SECRET_ACCESS_KEY" \
    -H "x-amz-security-token: $AWS_SESSION_TOKEN" \
    -H "anthropic-workspace-id: $ANTHROPIC_AWS_WORKSPACE_ID"
```

That command is the Get Skill operation as it is called on Claude Platform on AWS.